**The AI handles our whole pipeline but seems lost on the tricky edge cases. Where should my time go?**

Put it into those hard cases. In Claude Academy's AI Fluency for Scientists (beta), this role is called "You calibrating the system." The AI does the whole workflow, but it doesn't know what good looks like on the hard cases. You review the hardest ones and explain what the AI got wrong. It differs from the neighboring role, "You running the system," where you watch how well a routine, repeating workflow performs and fix its weakest step. In both roles you stay accountable for the work that comes out.